**Citations in Demographic and Health Surveys MCP results**

The Demographic and Health Surveys (DHS) MCP is a Model Context Protocol integration on the Claude marketplace that lets AI tools query the DHS Program's public aggregate-indicator API. According to its listing, every result it returns includes an appropriate citation. That citation has three parts: the survey, the country, and the year. The listing's own wording is "All results include appropriate citation (survey, country, year)."